Every Friday, a developer at a language-learning app skims a dozen chats from the Claude-powered support bot. Some replies are true but beside the point: a learner asks why a streak reset and gets a general tour of how streaks work. With thousands of chats a week, skimming by hand covers very little.

What she is eyeing informally is response relevance, which assesses how well Claude's response addresses the customer's specific question or issue. The method is to take a set of conversations and rate the relevance of each response in them. To do this at scale, use LLM-based grading, in which a large language model does the rating in place of a person. The score to aim for is 90 percent or above. The streak reply would rate low, because it skipped the learner's actual problem.